An employee who is Organization Admin in the company's Claude API organization, but lacks that role in one of the organizations already linked to it in Anthropic's Verification Portal, doesn't meet the prerequisites, since the role is needed in all of them. A sign-in with a work email on the company's domain is also required, and an individual account won't do. Anthropic must be able to verify the established organization from public records, and a decision may be several weeks away. These rules govern applying from a vendor's link.